More than 5 million messaging actions a month was the volume that Claude powered for one sales engagement platform, according to a customer story published by Anthropic. High messaging volume had been a source of initial cost concerns when the company was evaluating models, before Claude 3.5 Haiku won its blind test. The company is Apollo, which supports thousands of customers from startups to enterprise sales teams.